Claude in Chrome does different amounts of work alone and in a pair. By itself, the Anthropic extension navigates, extracts information and takes actions in the browser. When it is paired with Claude Cowork, Chrome becomes the research layer for larger tasks: it gathers information from the web, and Claude Cowork then produces finished files such as Excel workbooks, PowerPoint decks and formatted reports, with no copying and pasting.